Staff logins for a theater-lighting rental company's agent system were reworked after its upgrade. Now the company is returning to the previous version with the previous configuration, and nobody has asked what the stale login settings would do.

Self-hosted Claude Managed Agents lists its sign-in issuers in `auth.issuers`. A rollback uses the files from before the upgrade, so they hold the earlier value. Replace it with the current value. If the old one stays, one person might be able to pass as another.

A second check applies if the deployment uses workload authorization grants. A rollback can lose the grants' credentials or bring back access that was removed. Grants have their own rollback rules, and the operator should read them before continuing with any other rollback step.